**Q: Does Claude's computer use toolset have a way to just pause? Or should I write a custom sleep tool?**

No custom tool is needed. `wait` is one of the 17 members of `computer_toolset_20260801`, and it pauses before the next action. Its only parameter is `duration`, measured in seconds, with a maximum of 300. A typical use is giving an application time to load. As with every member, your application carries out the call, so your handler performs the pause. A five-second wait arrives like this:

```json
{
  "type": "tool_use",
  "id": "toolu_...",
  "name": "wait",
  "toolset_name": "computer",
  "input": { "duration": 5 }
}
```